Sprint planning at a meeting-notes product includes a ticket to write a second API client for a new Anthropic program. The team already has working code that onboards customers to zero data retention (ZDR), and one engineer asks how much of it carries over.

For Enterprise Frontier Safeguards (EFS), two sets of requests are shared with ZDR: the ones that download Anthropic's eligibility list, and the one that marks a customer's user profile as eligible. The existing client can make those calls for EFS onboarding.

The team also has a choice of shape through the Claude API. It can create a user profile for a customer who has none and mark it afterward, or it can create and mark the profile in one request. Access to the list for EFS comes after the platform is approved and has accepted the EFS terms.